**`manifest_error_code`, `plugin_errors`, `plugin_warnings`: meaning by location**

`manifest_error_code`, the `error_code` on a `plugin_errors` entry, and the `error_code` on a warning are the three places where a marketplace validation report in the Claude Enterprise Plugins API carries a stable code. New codes might be added, so an unfamiliar one is interpreted by its location:

| Location | Meaning |
| --- | --- |
| `manifest_error_code` | The content could not be validated. |
| `plugin_errors` entry | The plugin would be skipped. |
| Warning | Validation found no reason to skip the plugin. |